**We send automatic-control failures to IT and manual ones to a governance team. Can code split Compliance API Security posture results that way?**

Mostly, but by inference, since no field in the response names a control as automatic, manual or information-only. Most `status` values imply the kind. The ambiguous failure is `failed`, which occurs on automatic and manual controls alike; there, a `null` `current_value` marks the manual one.

```python
def failed_kind(control):  # Python; control["status"] == "failed"
    return "manual" if control["current_value"] is None else "automatic"
```

The status `review`, also rated `failed`, occurs only on automatic controls. Two statuses reveal nothing about the kind: `not_applicable` and `not_evaluated` can occur on any control, so leave those unclassified.